**How to find a relevant story on claude.com/customers**

A reader who wants to see how other organizations use Claude can start at claude.com/customers, where Anthropic collects its customer stories. The collection can be filtered four ways, and the right filter depends on the question being asked.

1. **Filter by product when the question concerns one Claude product.** The headlines name several. Claude Code appears in the Pictet story, whose headline says the company turns weeks of work into hours. Claude Cowork appears in stories about Miro, Cyera, Blank Metal, HubSpot and Brainlabs. Claude Enterprise appears in stories about Jamf and Cyera, whose headline describes scaling agentic AI across 1,500 employees.

2. **Filter by industry to look for organizations doing similar work.** The headlines describe Blank Metal as a lean professional services firm, Brainlabs as a media agency, and Cox Communications as the largest privately-held telecom company in the US.

3. **Filter by company size or region to look for a comparable scale or location.** One headline, for example, says Quantium scales Claude across Australia's largest enterprises.

Above the browsable list, Anthropic's page singles out two companies as ones that count on Claude. T-Mobile is one, and the page says more than 140 million customers count on it. Harvey is the other, described by the page as the company that the world's top lawyers count on. In each case the page follows that claim with a matching line: "T-Mobile counts on Claude" and "Harvey counts on Claude."